**Committed symlinks with `..` in a worktree-isolated Claude Code session**

A repository may contain a committed symlink like `docs/current -> ../README.md`, where the target includes `..`. In a Claude Code session or subagent isolated in a worktree, edits routed through such a link can be stopped over and over. The fix is to have Claude work on the target file at its real path. A link of this kind is the likely reason when the worktree-isolation guard repeats its "cannot be safely resolved" block on a single file.